The encryption key of a Google Cloud customer-owned bucket in Enterprise Frontier Safeguards (EFS, in beta) is not a switch for Anthropic's access. With the key disabled, Anthropic's accounts can still list and delete objects. Access ends when Anthropic's grants, the `google_storage_bucket_iam_member` resources, are removed, which should happen only after the Anthropic account team confirms that Anthropic has stopped using the bucket.